# Lookup: what SEP-1302 suggested for each MCP Steering working group

A reader who meets the name of an old Steering working group in Model Context Protocol (MCP) history can use this table to see how SEP-1302 (created 2025-08-05, status Final) proposed to classify it. In that SEP, a Working Group (WG) produces deliverables such as SEPs or implementations, and an Interest Group (IG) defines problems through discussion.

| Steering group | Suggested outcome |
| - | - |
| All official SDK groups | Working Groups |
| Registry | Working Group |
| Documentation | Working Group |
| Inspector | Working Group |
| Server Identity | Working Group |
| Agents | Working Group for Long Running / Async Tool Calls |
| Governance | Working Group, or retired if no more work remained |
| Auth | Interest Group plus the WGs client-registration, improve-devx, profiles and tool-scopes |
| Security | Interest Group, perhaps with a Security Best Practices WG |
| Transports | Interest Group |
| Connection Lifetime | Retire |
| Streaming | Retire |
| Spec Compliance | Retire |

Some rows were tentative. The Agents entry left open whether an Agents IG should sit on top of the Working Group, and the Security Best Practices WG was only a possibility. Spec Compliance was described as a good idea that had gone stale, with the hope that someone would spearhead a new Working Group for it.

A new label was not meant to alter routine work. SEP-1302 suggested no major change to the day-to-day activity of existing groups, because an active group would easily meet the IG or WG expectations by carrying on as it was.

The table shows a suggested path from a historical record, and it does not reflect anything changed after the SEP was finalized.